# Five mistaken beliefs about thinking on Claude Sonnet 5.5

**"Up-front thinking can be switched off at any effort level."**
On the Claude API, the lowest thinking setting for Claude Sonnet 5.5 is `thinking: {"type": "between_tools"}`, the replacement for running with thinking off. It works at `high` effort or below. Pairing it with `xhigh` or `max` returns a 400 error.

**"Telling the model not to think is a harmless backup."**
With `between_tools`, that instruction should be removed. It raises the chance that Claude Sonnet 5.5 writes internal XML tags into the output users see.

**"With `between_tools`, any `thinking` blocks can be discarded."**
Notes the model writes between tool calls arrive as `thinking` blocks once they exceed a sentence or two, and each block shows a summary of its note. Return them unchanged along with the rest of the assistant turn. A returned block hands the model its full note, which says more than the summary you saw.

**"Top accuracy on JSON reasoning tasks depends on a think-first prompt."**
For tasks that need a few steps of working out and use structured outputs (responses whose text is JSON matching your schema), the line "Think the problem through before you answer." helps under adaptive thinking. The highest accuracy, though, comes from `xhigh` effort with adaptive thinking, even when the line is absent. Expect more output tokens than at `high`.

**"Answering in one request and formatting in a second is the obvious fix."**
Testing on Claude Sonnet 5.5 showed that one request for the answer followed by one for the JSON gave high answer accuracy and high JSON compliance. Cost and latency were both very high.